Organizations that already hold an Anthropic commitment can put it toward a CrowdStrike security product sold through the Claude Marketplace. The option depends on that commitment already being in place, and the listing directs interested buyers to contact the team about the right purchasing path. The product covered is CrowdStrike Charlotte AI, an AI-native cybersecurity platform powered by Claude.